# How the Sentry triage quickstart for Claude Managed Agents is built

The `managed-agents/sentry` directory of the anthropics/claude-quickstarts GitHub repository contains a scheduled deployment on Claude Managed Agents. A cron schedule starts a Managed Agents session. The session searches Sentry through Sentry's hosted MCP (Model Context Protocol) server, optionally asks Sentry's Seer for root-cause analysis, and writes its findings to `/mnt/session/outputs/TRIAGE_REPORT.md`.

## What the agent may call

The agent is configured with `mcp_servers` together with a fail-closed `mcp_toolset`. Four tools are enabled:

- `search_issues`
- `search_events`
- `get_sentry_resource`
- `analyze_issue_with_seer`

## How it authenticates

Access to Sentry rests on a refreshable `mcp_oauth` credential stored in a vault, the Managed Agents resource that holds credentials. The credential is keyed to `https://mcp.sentry.dev/mcp`. According to the quickstart's README, Anthropic attaches it to the agent's connection to that server and refreshes it with the stored refresh token. The sandbox in which the session runs never holds a token.

## Where the resources come from

One script, `./agents/setup.sh`, provisions these parts. It requires version 2.0 or later of the `ant` CLI, plus `jq` and `uv`. The script first writes the Sentry organization and project slugs to `sentry-config.json`, an ignored file. Next it runs:

```
ant apply --yes agents environments vaults
```

That command creates the agent, the environment and the vault, and records their IDs in `claude-lock.json`. Finally, if the vault has no credential for `https://mcp.sentry.dev/mcp`, the script runs `oauth_setup.py` to obtain the OAuth grant and save it there.